Data engineers who work with Apache Airflow and Astronomer and want Claude's help with their pipelines have a dedicated entry in the Claude plugin marketplace. That entry presents itself as a comprehensive data engineering toolkit for those two platforms. The plugin is called Astronomer Data Agents, and its page sits at claude.com/marketplace/plugins/astronomer-data-agents.